Why would an agent on Claude Fable 5.2 run several tools in a row while its interface shows nothing? One cause is an app that displays text blocks only. The notes meant for the user travel elsewhere: each sits in a separate thinking block just ahead of the tool call it leads into, and that block is empty unless the request asks for its text. These notes are progress updates. On the Claude Messages API, a request makes them readable by sending the `thinking-display-updates-2026-08-18` beta with `thinking.display` set to `"updates"`.